**I've been reading about the Discord plugin for Claude Code, and I want to check something before I try it. My understanding is that pairing, allowlists and policy all go through one slash command rather than a separate command for each. Have I got that right?**

You have it right. The Discord plugin, a messaging bridge that gives Claude Code a Discord channel, names one command for managing its built-in access control:

```
/discord:access
```

According to the plugin's listing in the Claude plugin marketplace, `/discord:access` is how you manage all three of the things you mentioned: pairing, allowlists, and policy.